Debugging a broken preserved-thinking conversation goes faster with a hint about the shape of the edit and the first request path that changed. The Claude API sometimes supplies both, as `pattern` (worded the way the diff script `prefix_diff.py` words it) and `changed_validated`, on responses that report a thinking-block drop or an `error`-mode 400. Log them if they arrive, but build nothing that requires them: they travel in an unpublished header that may change or disappear without notice, `anthropic-thinking-prefix-mismatch`.